**Q: A colleague asked whether our Claude API eval has enough "headroom." What does that mean, and how would I check?**

Difficulty headroom is the room left between current scores and the top of the scale. You check it by pulling up existing results, if you have any, and looking at how the scores are spread. The number to watch is the baseline, meaning the configuration you start from. Once it sits at about 95% or higher, the eval cannot discriminate at the top: strong models, prompts or configurations bunch together, and the scores no longer tell the best ones apart. Look at the bottom of the range as well, because everything scoring around 0% more often signals a case or grader bug than an impossible task.